`MAX_AGE_SECONDS`, in `src/route-signature.ts` of Anthropic's Slack × Claude Managed Agents bridge, limits how long a signed reply route stays valid. The signed text includes an issued-at time, and a route older than 24 hours is refused, so one whose delivery keeps failing does not stay live with no end. An agent run longer than that loses its reply unless the value is raised. Separately, rotating `SLACK_SIGNING_SECRET` invalidates the signatures of sessions still running, and their replies are dropped with a log line.